Keeping a React interface in step with Zoom Video SDK for Web recording means listening for events and later removing those listeners. An effect can register one handler for `recording-change`, which sets the status from `payload.state`, and another for `individual-recording-change`, which shows a consent dialog when the state is `'Ask'`. Its returned cleanup unsubscribes both, and it depends on `client` and `recordingClient`. This pattern appears in the Zoom plugin's `RecordingControls` example in anthropics/knowledge-work-plugins.

```typescript
useEffect(() => {
  // ...
  client.on('recording-change', handleRecordingChange);
  client.on('individual-recording-change', handleIndividualRecording);

  return () => {
    client.off('recording-change', handleRecordingChange);
    client.off('individual-recording-change', handleIndividualRecording);
  };
}, [client, recordingClient]);
```